# Listing an organization's Workspaces in the Claude API

The Claude API exposes an organization's Workspaces through the List Workspaces endpoint, `GET /v1/organizations/workspaces`. Results arrive one page at a time. The optional `limit` query parameter sets the page size: it accepts values from 1 to 1000, and a request without it receives up to 20 items.

A minimal call authenticates with a bearer token. The `anthropic-version` header is optional for this endpoint, and it is shown here with the value `2026-10-21`:

```bash
curl https://api.anthropic.com/v1/organizations/workspaces \
    -H 'anthropic-version: 2026-10-21' \
    -H "Authorization: Bearer $ANTHROPIC_API_KEY"
```

The response body has four top-level fields. `data` is the array of Workspace objects, `first_id` and `last_id` hold the IDs at either end of that array, and the boolean `has_more` says whether further results exist in the requested page direction.

An example Workspace object inside `data` looks like this:

```json
{
  "id": "wrkspc_01AbCdEfGhJkLmNpQrStUvWx",
  "archived_at": "2024-11-01T23:59:27.427722Z",
  "compartment_id": "f8a7b6c5-4d3e-4f1a-8b9c-0d1e2f3a4b5c",
  "created_at": "2024-10-30T23:58:27.427722Z",
  "data_residency": {
    "allowed_inference_geos": "unrestricted",
    "default_inference_geo": "global",
    "workspace_geo": "us"
  },
  "display_color": "#6C5BB9",
  "external_key_id": "ekey_01SDCCSbTxrXDpWc1phhtcfK",
  "name": "Workspace Name",
  "tags": {
    "env": "prod",
    "team": "platform"
  },
  "type": "workspace",
  "user_profile_id": "uprof_01SDCCSbTxrXDpWc1phhtcfK"
}
```

Three of the identifiers in this example carry a recognizable prefix. The Workspace's own `id` begins with `wrkspc_`, the `external_key_id` begins with `ekey_`, and the `user_profile_id` begins with `uprof_`. The `type` field has the value `"workspace"`, and `data_residency` is a nested object with three keys: `allowed_inference_geos`, `default_inference_geo` and `workspace_geo`.